**`default_config` and `permission_policy` spellings by SDK**

`default_config` and `permission_policy` are settings of an MCP (Model Context Protocol) toolset in Claude Managed Agents (beta). The Java and PHP SDKs call them `defaultConfig` and `permissionPolicy`. In the C# and Go SDKs they are `DefaultConfig` and `PermissionPolicy`, and the neighboring fields are capitalized too: `Configs`, `Enabled`, `Name`, `Type` and `Tools`. The path `default_config.enabled` thus reads `defaultConfig.enabled` in Java and PHP, and `DefaultConfig.Enabled` in C# and Go.